**Q: So I have a lookup tool on my MCP server, and people might know the resource's ID or they might know its name. How do I write a schema that says "give me one or the other"?**

Use a composition input schema. For a `Tool` in the Model Context Protocol (MCP) 2026-07-28 schema, define both `id` and `name` under `properties` at the root, then add `oneOf` branches that contain nothing but `required`:

```json
"inputSchema": {
  "type": "object",
  "properties": {
    "id": { "type": "string" },
    "name": { "type": "string" }
  },
  "oneOf": [{ "required": ["id"] }, { "required": ["name"] }]
}
```

Keep the `"type": "string"` constraints out of the branches. Type constraints placed inside `oneOf` are not enforced for the branch that doesn't match.